"I didn't realize that it was right before my flight," said Mya, an early-access tester, about a call that she had coming up with a potential client. The timing had been caught by an agent that read her calendar, prepared a brief for the call and offered to move it. She added, "I love that proactivity." The agent was Claude Duet, built around Claude Opus 5.5, and Anthropic told her story in the article that introduced the app.